Release notes for an open-source video editor are drafted from commit messages by a script that calls the Claude API. The maintainer points the script at several current models to compare cost, and every request fails before producing text. The request body still carries a thinking block copied from an old example.

This matches a measured case. In one migration, a planted legacy thinking configuration with a dated budget-tokens shape was rejected outright, at the field level, on every current Claude model. Probes verified it. No comparison could run until the configuration had been re-authored.

The maintainer should check the request parameters against the current API surface, with the model-migration guide, and rewrite the thinking configuration before measuring. A request that then succeeds still deserves scrutiny: the period-correct legacy form that runs everywhere inflates cost instead of crashing.